**The `key_file` in my server settings is `/run/cma-server/agent-identity/signing-key.pem`, but I'm running `check-gateway` from the extracted archive on my machine. How should I prepare its config?**

On self-hosted Claude Managed Agents, `cma-server check-gateway`, which tests an MCP gateway with agent tokens, gets a separate settings file such as `check-gateway.yaml`. Copy in only the `mcp` and `agent_identity` sections of the server's settings, plus `limits.mcp_call_timeout` when the server sets it.

Then edit `key_file` in the copy so that it gives the key's location on the machine running the command:

```yaml
agent_identity:
  issuer: https://agents.example.com
  key_file: ./agent-identity/signing-key.pem
  direct:
    audiences:
      - audience: https://mcp-gateway.example.com
        urls:
          - https://mcp-gateway.example.com
```

If you moved the key's directory into `compose`, the path is `./compose/agent-identity/signing-key.pem`.